Imagine a weather tool that has already answered for Paris when the next streamed turn from the Claude API fails. Looping over the same beta tool runner again is not possible in the TypeScript SDK (`@anthropic-ai/sdk`), since a consumed runner is finished. The replacement should start from the history that includes the Paris result and leaves out the broken turn, so the finished call is not repeated. That history sits in `runner.params`.

```typescript
console.error("tool input unparseable or connection dropped, re-issuing the turn");
runner = client.beta.messages.toolRunner({ ...runner.params });
```